Gabriel's dashboard has room for one line per insurance claim, but Claude returns long memos through the Claude API. He needs a short, complete decision every time.

To shorten the visible response, he prompts for it: he specifies the exact output shape, ideally with an example. He keeps `max_tokens` generous, because the model never sees that ceiling and a response that hits it is cut off mid-thought. With the Anthropic Python SDK, where `MODEL` holds his model string and `claim` is his record:

```python
import anthropic
client = anthropic.Anthropic()

r = client.messages.create(
    model=MODEL,
    max_tokens=4096,
    messages=[{
        "role": "user",
        "content": (
            f"Claim {claim['id']}: {claim['summary']}\n\n"
            "Respond with exactly one line and nothing else:\n"
            "DECISION: <APPROVE|DENY|SUPERVISOR|FRAUD> | AMOUNT: $<n> | REASON: <≤20 words>\n"
            "Example — DECISION: APPROVE | AMOUNT: $3700 | REASON: covered collision, "
            "clean history, within authority."
        ),
    }],
)
```

The prompt tells Claude precisely what a complete answer looks like. If Gabriel also wanted less reasoning, effort would be the lever for that.